On one development team, habits differ sharply. A backend engineer rarely leaves the command line, a frontend colleague works inside her code editor, and the release engineer cares mostly about the automated build pipeline. Their lead asks whether an AI coding agent would force everyone into a single interface. Factory's Claude Marketplace listing says that its Droids, the platform's Claude-powered agents, operate across five surfaces: the terminal, the IDE (integrated development environment), the web, the desktop and CI/CD (continuous integration and delivery pipelines). So the backend engineer could use the terminal, the frontend developer the IDE, and the release engineer CI/CD. The listing adds that Droids work with context taken from repositories and from connected tools.